**My dev container is built on a Node.js image already. I assume I still have to list the Node feature next to Anthropic's Claude Code one?**

You don't. When a container already has Node.js installed, the claude-code feature from Anthropic's anthropics/devcontainer-features repository can be used directly, without the Node.js feature. A container based on a Node.js image qualifies, and so does one that uses nvm. In that case a single entry in devcontainer.json is enough to install the Claude Code CLI:

```json
"features": {
    "ghcr.io/anthropics/devcontainer-features/claude-code:1": {}
}
```

The condition is that Node.js is already present in the container, since the claude-code feature requires Node.js and npm to be available.